**Q: Checking something: with strict sandbox mode on, Claude Code runs a Python command without asking even if I put an environment variable in front of it?**

That is correct from Claude Code 2.1.292, which improved sandbox auto-allow, the behavior that lets commands run without a prompt. The condition is that strict sandbox mode is set in user settings, managed settings or `--settings` settings. When it is, an interpreter command with an env var prefix runs unprompted. The changelog's example is:

```bash
FOO=bar python3 app.py
```

Here `FOO=bar` is the env var prefix and `python3` is the interpreter.